# Runbook: keeping files and batches out of a Claude Platform on AWS workspace entirely

**When this applies.** A workspace on Claude Platform on AWS handles Zero Data Retention (ZDR) data that must not persist server-side, and it must never hold files or batches. Synchronous inference through `POST /v1/messages` should continue.

**Step 1: Confirm that an Allow policy is attached.** The lockdown consists of a Deny, and a Deny-only IAM policy gives the principal no access by itself. Pair it with the managed `AnthropicInferenceAccess` policy or with a custom policy that allows synchronous inference on the single workspace.

**Step 2: Recognize what the basic lockdown omits.** The common version denies `CreateBatchInference` and `CreateFile`. That prevents new batches and uploads, but every get, list, cancel and delete action stays undenied until you name it. This matters with `AnthropicInferenceAccess`, whose `Get*` wildcard covers `GetFile` (file content download) and `GetBatchInference` (batch results download).

**Step 3: Deny all nine actions on the workspace ARN.** Add three more file actions and four more batch actions to the two creation actions:

```json
{
  "Version": "2012-10-17",
  "Statement": [
    {
      "Effect": "Deny",
      "Action": [
        "aws-external-anthropic:CreateFile",
        "aws-external-anthropic:GetFile",
        "aws-external-anthropic:ListFiles",
        "aws-external-anthropic:DeleteFile",
        "aws-external-anthropic:CreateBatchInference",
        "aws-external-anthropic:GetBatchInference",
        "aws-external-anthropic:ListBatchInferences",
        "aws-external-anthropic:CancelBatchInference",
        "aws-external-anthropic:DeleteBatchInference"
      ],
      "Resource": "arn:aws:aws-external-anthropic:us-west-2:123456789012:workspace/wrkspc_01AbCdEf23GhIj"
    }
  ]
}
```

**Step 4: Substitute your own values.** Replace the region, account ID and `wrkspc_...` ID with those of your workspace. The region in the ARN matches the region the workspace is bound to.

**Step 5: Check that `CreateInference` is absent from the Deny.** That action authorizes `POST /v1/messages`, which this lockdown leaves available.